`runningContext` is a field on the response of the Zoom Apps SDK's `config()` call, and it tells a web app where inside Zoom it is running. Its values include `'inMeeting'`, `'inMainClient'`, `'inWebinar'` and `'inImmersive'`. After configuration, `zoomSdk.getMeetingContext()` returns an object whose `meetingID` field holds the meeting ID. This example, adapted from the Zoom plugin's `zoom-apps-sdk` skill, logs both:

```javascript
const configResponse = await zoomSdk.config({
  capabilities: ['getMeetingContext'],
  version: '0.16'
});
console.log('Running context:', configResponse.runningContext);

const context = await zoomSdk.getMeetingContext();
console.log('Meeting ID:', context.meetingID);
```